**When Claude Code refuses or questions an artifact's source file**

An allow rule on the `Artifact` tool does not approve publishing an artifact (a live claude.ai page) from a file that Claude needs your approval to read. Outside `bypassPermissions` mode, Claude Code either asks first or refuses that file; in auto mode, the classifier reviews in place of you. If the file lies outside your working directories, make its folder one of them. Do that with the `/add-dir` command mid-session or the `--add-dir` flag when launching.